**The client's result loop in programmatic tool calling**

The result loop is the cycle a client runs during programmatic tool calling, the Claude API feature in which Claude's code calls your tools (`code_execution_20260120` or later). On each pause, the client does the following:

1. Collects every pending `tool_use` block whose `caller` names a code execution version.
2. Runs each tool and builds one `tool_result` per call.
3. Puts all of those results in one user message and sends the request.

If the next response pauses again, the client repeats the cycle. A waiting call raises a `TimeoutError` inside the code after about 4 minutes.